An operations manager at a logistics company has to decide whether a dedicated document service is worth adding to his team's Claude setup. His two questions are what it costs to read a document and how often the result is right.

The Claude marketplace listing for the LlamaParse plugin addresses both. It claims that LlamaParse "helps you achieve the Pareto frontier in cost and accuracy," meaning the set of options where neither measure can be improved without giving up some of the other. The listing puts numbers on this: reading documents at 4x lower token costs and with up to 5x higher accuracy.

Both figures are the listing's own claims. The accuracy figure is stated as an upper limit, "up to 5x," so he should not read it as a typical result. Using the plugin requires a LlamaParse account.